**Auto-compact for 1M-context models**

Auto-compact, Claude Code's automatic compaction of a session's context, was improved for 1M-context models in Claude Code 2.1.260 (September 3, 2026). Two things changed. Opus and Fable sessions began compacting shortly before the 1M-token limit, and recovery compaction on very large contexts no longer timed out at 10 minutes.